Developers who resend the same tool definitions, system instructions, background context and examples with every Claude API call can have that material cached and reused. The layout has two steps. First, move all the unchanging material to the front of the prompt. Second, flag the content block where the reusable material stops. That flag is an explicit cache breakpoint, and it is set by adding the `cache_control` parameter to the block, as in `"cache_control": { "type": "ephemeral" }`.